An event production company wants a timeline of every post in the Slack channel where a festival was planned. Claude Tag was in that channel, so the developer plans to rebuild the timeline from Claude's transcripts alone and let the Slack history go.

The timeline would have gaps. The Compliance API's remote session endpoints, open to Claude Enterprise organizations with a Compliance Access Key holding `read:compliance_user_data`, return Claude Tag session transcripts: user prompts, assistant responses, and tool calls and results. Claude doesn't receive every Slack post, and the transcript itself does not include every message that Claude received. Use the transcripts to see how the conversation with Claude went, and keep the Slack history as the record of every post in the channel.